**Q: I'm new to this and a bit lost. The S&P Global earnings preview report shows an "NTM P/E" for the company. Where does that forward-looking number come from?**

It is the current stock price divided by NTM EPS, a forward earnings-per-share figure. The report template for the earnings-preview-beta skill in the S&P Global plugin (anthropics/financial-services repository) defines NTM EPS as the sum of the next 4 quarterly consensus mean EPS estimates. Those estimates come from S&P Capital IQ through this call:

```
get_consensus_estimates_from_identifiers(identifier='[TICKER]', period_type='quarterly', num_periods_forward=4)
```

The template's appendix row writes out the division with sample quarter labels Q4'25E, Q1'26E, Q2'26E and Q3'26E in the denominator, and each of those estimates links to its own appendix entry.